**One line per batched request**

When a Claude API client downloads the outcome of a Message Batch, it receives a stream of lines, with one JSON object per line and one request's result per object. The format is a `.jsonl` file. Code that expects a single JSON object covering the whole batch will not match this shape. The streamed file comes from `GET /v1/messages/batches/{message_batch_id}/results`, the Retrieve Message Batch results endpoint.